The error `File has not been read yet` can stop an Edit in a TypeScript Agent SDK session, for instance when the application dropped an earlier `Read` result from the conversation context and Claude edits that file next. Marking the file as already read avoids the failure. From TypeScript SDK v0.2.83, `Query.seedReadState()` does this, taking the path and the modification time at that earlier read. A file modified since then is not marked, and a resolved promise doesn't reveal which outcome occurred.

```typescript
// q is the Query object; stat holds the file's stats from the earlier read
await q.seedReadState(path, Math.floor(stat.mtimeMs));
```